An app that logs people in with their Claude accounts may later need to confirm that a user's access is still in place. It can do so by getting a fresh ID token. Sign in with Claude, a beta Claude Platform feature, provides later tokens to apps that ask for offline access. Signing in this way creates something that either side, user or developer, can end, and it is called a sign-in connection.